A podcast transcription startup took its Amazon S3 bucket off the last Claude Platform workspace weeks ago. The Claude Console still lists the bucket as **Draining** under **Storage destinations**, and the engineer who checks it every morning wonders when it will finish.

Waiting won't change it. With customer-owned storage for Enterprise Frontier Safeguards (EFS), a beta feature, **Draining** is the status of a bucket that has been taken off every workspace, and it doesn't end by itself. While it shows, the startup keeps both the bucket and Anthropic's access to it.

To end **Draining** for a bucket being retired, the engineer deletes the storage destination. Removing Anthropic's access comes later, once the delete finishes or the Anthropic account team says to go ahead. Claude Platform on AWS is an exception: a destination that a workspace has used can't be deleted there, so the bucket stays **Draining**.